**Is there any official guidance on a retention window for our own Claude Platform on AWS activity logs, or do we just pick a number?**

There is a recommendation. Anthropic suggests logging your activity on a rolling basis of at least 30 days. Thirty days is the suggested minimum, so a longer window also satisfies it. The purpose is twofold: understanding your usage patterns and investigating issues when they come up.

If AWS CloudTrail is where you keep that history, check what it actually records. Inference calls on Claude Platform on AWS are Data events, which CloudTrail logs only with explicit data event logging configuration and additional charges. For investigations, the `x-amzn-requestid` and `request-id` response headers are useful values to store.